**When should my retry logic update the saved cursor while paging the Compliance API? We see the occasional 5xx.**

Update it only after you have stored the page that the new cursor points past. A failed request, whether a 5xx, a timeout, or a network error, does not advance your position, so resend the identical request with the identical cursor. Any cursor or page token that came from a successfully returned page stays valid. The exception is page tokens on the local session endpoints over longer pauses: local session message tokens expire 24 hours after a walk's first page (a walk is one pass through the pages), and local session list walks should also finish within 24 hours.